What does it cost to classify one support ticket with Claude? The answer is calculated from two quantities: how many input tokens the call consumed and how many output tokens it produced. Both statistics arrive with the Messages API response itself. In the Anthropic Python SDK, where `message` is the object returned by `client.messages.create(...)`, they are found in `message.usage`. Anthropic's ticket routing evaluation function passes them back to its caller as the last return value, ready for the cost calculation:

```python
usage = message.usage
...
return summary, intent, correct, usage
```